**Q: What does `thinking-binding-controls-2026-08-01` do? I found it in a Claude Fable 5.2 error message.**

It's a beta value for the `anthropic-beta` header, and two of its uses come up when migrating to Claude Fable 5.2. First, it's required if you want to set `thinking.block_binding.prefix_mismatch_behavior` to `"drop_block"`. That setting drops thinking blocks invalidated by mid-conversation edits to `system`, `tools` or earlier messages, where the default returns a 400 error; treat it as a stopgap. Second, it makes silent drops visible. When a conversation moves from Claude Fable 5.2 to a model that can't read its thinking blocks, `input_transformations` lists each dropped block with `reason: "model_binding_mismatch"`.

```text
anthropic-beta: thinking-binding-controls-2026-08-01
```